`overloaded_error`, sent with status 529, can be the response to a Claude structured outputs request that carries a JSON output schema. In this setting it means the API is busy compiling schemas, and it is returned before Claude runs. The right reaction is to retry later. It is distinct from the 429 `rate_limit_error` with code `schema_compilation_rate_limit_exceeded`, which concerns an organization's share of compile time, although that case also returns a 529 on Amazon Bedrock and Claude Models on Google Cloud (Google managed).